Marcus is setting up Claude Code for a new hire, Dana, who works with a screen reader. He wants the terminal output to suit her reader, he wants team news to greet people at launch instead of getting buried in chat, and Dana finds the recap that appears after a break repetitive.

Claude Code has one setting for each. `axScreenReader` renders screen-reader friendly output. It can go only in user or managed settings, so it belongs in Dana's `~/.claude/settings.json` or in what the organization deploys, not in the repository's files.

The other two are accepted in any settings file. `companyAnnouncements` shows the organization's announcements at startup, and Marcus can add it to the project's `.claude/settings.json`. `awaySummaryEnabled` is the key for turning off the session recap shown when you come back to the terminal; Dana can set it in her user file.